Chiamaka's branch for Anthropic's Rust SDK has grown to hold a large feature and two unrelated fixes, with a one-line description.

The anthropic-sdk-rust `CLAUDE.md` asks for one logical change per PR, with a large feature split into stacked PRs. If she replaces her PR, she closes the old one with a link to the new one. A behavior change is ported to the other SDKs with the sibling PRs linked, or she says why it is specific to this language.

Each description says what was wrong, what changed and how she knows it works. It lists every new public name, parameter and option. It calls out behavior changes, wire-level changes, breaks in hand-written API, divergence from the other SDKs and anything she could not verify. She updates it when a later commit changes the scope.